A contractor joins a company's team and tries to hook up his favorite tool in Claude Code with `claude mcp add`. The command exits with code 1:

```text
Cannot add MCP server: your organization's managed settings allow only MCP servers that plugins provide. Install a plugin that provides this server, or ask your administrator to make it available.
```

The organization's managed settings set `strictPluginOnlyCustomization` to `true`, or to a list that includes `mcp`. Under that setting Claude Code doesn't load MCP servers from `~/.claude.json` or `.mcp.json`, so `claude mcp add` and `claude mcp add-json` refuse to save a server that would never load.

A colleague remembers the same command appearing to succeed. Before v2.1.284, these commands did save the server and report success, but the server never loaded. The contractor needs a plugin that provides the server, or help from the administrator.